**The session-report skill: analyzer, template and narrative**

Anthropic's `anthropics/claude-plugins-official` repository on GitHub contains a skill called session-report, defined in `plugins/session-report/skills/session-report/SKILL.md`. The skill produces an explorable HTML report of Claude Code session usage, covering tokens, cache, subagents, skills and expensive prompts. Its raw material is the set of transcripts in `~/.claude/projects`, and the finished report is a self-contained file saved to the current working directory.

Three parts divide the work. The first is an analyzer script, `analyze-sessions.mjs`, which is bundled in the same directory as `SKILL.md`. Claude runs it by its absolute path and sends the JSON output to a temporary file, with `<skill-dir>` standing for that directory:

```sh
node <skill-dir>/analyze-sessions.mjs --json --since 7d > /tmp/session-report.json
```

The second part is a bundled HTML template. It holds an element, `<script id="report-data" type="application/json">`, whose contents Claude replaces with the analyzer's full JSON. The page's JavaScript then draws the hero total, every table, the bars and the drill-downs from that blob automatically. Sorting, expand/collapse behavior and block-character bars all come from the template too.

Claude is the third part, and the skill states its role this way: "Your job is data + narrative, not markup." The commentary it adds is meant to be terse and specific, pointing to actual project names, numbers and timestamps taken from the JSON. When the file is complete, the skill has Claude tell the user the path where it was saved. Claude is told not to open the report or render it.